SSH keys written in Claude Code's `managed-settings.json` can have no effect in Claude Desktop even when they are spelled correctly. One cause is a second managed source on that computer. If Claude Code's mobile device management (MDM) policy sets any policy key at all, Desktop's default is to skip the SSH settings keys in the file. The fix, for users signed in with a Claude account, is to move `sshConfigs`, `sshHostAllowlist` and `disableDesktopLocalSessions` into the MDM policy.